Marta runs infrastructure for a logistics company, and a pilot project has ended. The pilot used an MCP tunnel created through the Claude API, and she wants it shut down for good so that nobody on the team keeps depending on it.

The Archive Tunnel endpoint of the Claude API does this job. She sends `POST /v1/tunnels/{tunnel_id}/archive`, replacing `{tunnel_id}` with the tunnel's ID, which begins with `tnl_`. The endpoint belongs to the Tunnels API, a research preview that needs the `anthropic-beta: mcp-tunnels-2026-06-22` header and may change without a deprecation period.

Before she sends the request, Marta confirms with the project lead that the pilot will not restart, because archival is irreversible. Once the MCP tunnel is archived, she cannot bring it back.